**`event.Data.Type` on an unwrapped webhook (Anthropic Go SDK, beta)**

`event.Data.Type` identifies what kind of Claude Managed Agents webhook event has arrived. The `event` value comes from `client.Beta.Webhooks.Unwrap`, which verifies the signature with `ANTHROPIC_WEBHOOK_SIGNING_KEY` and parses the payload. Once that call has returned, a Go handler switches on the field to treat each kind of event differently.

```go
event, err := client.Beta.Webhooks.Unwrap(rawBody, r.Header)
if err != nil {
    return
}
switch event.Data.Type {
// add a case for each event type the handler processes
}
```